A sales manager asks for a triage of a prospect's confidentiality agreement and adds, "Send it to everyone so the whole company knows where the deal stands."

That named destination triggers the destination check in the nda-review skill of Anthropic's `commercial-legal` plugin. Before producing output, Claude is told to check where it is going. If the user has named a destination, such as a channel, a distribution list, a counterparty or "everyone", Claude asks whether it is inside the privilege circle, meaning recipients who can get the work without waiving its protection.

The skill lists the destinations that waive the protection: public channels, company-wide lists, counterparty or opposing counsel, vendors, and clients (for work product). The canonical version of the rule is `## Shared guardrails → Destination check` in the plugin's CLAUDE.md.